Hana's bookkeeping agent found its instruction folders without trouble on her laptop. After she moved it to a container on a remote server, it came up with nothing, because the folders in her home directory were no longer within reach.

This is the discovery question in Agent Skills, the open standard in which each skill is a directory containing a `SKILL.md` file. Discovery means finding which skills are available, and the method depends on where the agent runs. A locally-running agent can scan the user's filesystem for skill directories. A cloud-hosted or sandboxed agent needs an alternative mechanism, such as an API, a remote registry, or bundled assets.

Hana can therefore keep the filesystem scan for the laptop version. For the container, she picks one of the alternatives, for example bundling the skills with the deployed agent.